Four duties define the main human job in software development as Anthropic foresees it: orchestrating the AI agents that write code, evaluating what those agents produce, supplying strategic direction, and making sure the system solves the right problems for the right stakeholders. Building software once meant primarily writing code, though engineering roles always involved many other skills. Anthropic's 2026 Agentic Coding Trends Report predicts this move and calls it a shift from implementer to orchestrator.